**Q: I run an MCP server, and an enterprise customer wants to control access from their identity provider. How much do I have to build?**

The core step for supporting MCP Enterprise-Managed Authorization is to use an authorization server that accepts ID-JAGs. An ID-JAG (Identity Assertion JWT Authorization Grant) is the token the customer's identity provider (IdP) issues to the MCP client, which the client exchanges at your authorization server for an access token.

A second step is optional: integrating with IdP admin APIs. You publish your server's resource descriptor, so that enterprise administrators can configure access policies for your server in their IdP admin console.